**Q: In Anthropic's marketing legal channel, Claude only looks for legal risk, correct? Fact-checking would be someone else's job.**

No, it helps with both. In the dedicated Slack channel for marketing legal review that Anthropic described on August 28, 2026, Claude Tag can spot issues for legal, such as unsubstantiated marketing claims, and it can also help check factual statements in the marketing content. The fact-checking is possible because Claude Tag has access there to three things: the company Slack, an internal knowledge index and the public web. Claude Tag is the product that brings Claude into chat tools like Slack. Product counsel Molly Villagra created this channel and set up its rules and instructions.